**Decision guide: precise coordinates from Claude for small targets and PDFs**

When you ask the Claude API for the pixel location of something in an image, the best preparation depends on the input and on the model's resolution tier, which is either standard or high-resolution.

*The target is small, such as a checkbox or an icon.* Downscaling costs small elements precision. You have two remedies. You can crop the region of interest and send only the crop, then add the crop's origin to each returned coordinate to get back to full-image positions. Or you can choose a high-resolution-tier model.

*You are weighing the two tiers.* Claude resizes to the largest aspect-preserving size within an edge limit and a budget of visual tokens, which measure an image's cost. Standard allows 1,568 px and 1,568 tokens. High-resolution allows 2,576 px and 4,784 tokens. The tier can decide whether a resize occurs at all: a 1075×1520 scan costs 2,145 tokens, which a high-resolution-tier model accepts unchanged, so its coordinates apply directly to the original file.

*The content is in a PDF.* Sending the document through PDF support leaves rasterization to the server, at page dimensions you can't set, and the coordinates then have no reliable mapping to the page. Convert pages to images on your side and pre-resize them to the size Claude would process.

*You are about to run a large batch.* Claude's spatial reasoning has limits in every one of these cases. Name the coordinate format you expect in the prompt, and inspect some results visually before scaling up.